Wen tried Claude Code on his own machine with his Amazon Bedrock credentials and liked it. Now he has been asked to bring it to forty engineers and a build pipeline, and his first idea is to have everyone click through the same prompts that he did.

Those prompts were the login wizard, which is the path for an individual signing in with their own Amazon Bedrock credentials. Claude Code also has a manual setup that configures Amazon Bedrock through environment variables in place of the wizard, for example in CI or a scripted enterprise rollout.

A team deployment should follow the manual setup steps, and it should pin model versions before the rollout begins. Pinning means fixing which Claude model versions Claude Code uses. Wen therefore scripts the environment variables, pins the versions, and only then rolls Claude Code out to the engineers and the pipeline.